ThoughtSpot bought Snowflake's inference API through Claude Marketplace and applied the purchase to its existing Anthropic commitment. Its product team could therefore start building with the API on budget already set aside. ThoughtSpot uses the API to run models like Claude against customers' data inside Snowflake. Anthropic reported the purchase on September 23, 2026, when using a commitment this way was in limited preview.